A food delivery company runs its order-chat service in its own Claude workspace. To learn what throughput the service really has, an engineer fetches the organization's limits, fetches the workspace's custom limits, and merges them by hand in a script.

The Rate Limits API, part of the Admin API, can do the merge itself. By default, `/v1/organizations/workspaces/{workspace_id}/rate_limits` returns only overrides, meaning values set specifically on that workspace. Adding the optional `include_inherited` query parameter returns the workspace's applicable limits in one request, covering overrides and values inherited from the organization:

```
/v1/organizations/workspaces/wrkspc_01JwQvzr7rXLA5AGx3HKfFUJ/rate_limits?include_inherited=true
```

The parameter defaults to `false`, so leaving it out keeps the overrides-only view. It must be a boolean: any other value returns a 400 error. The call needs Admin API credentials, such as a Console Admin API key.